Right after the system prompt in a Claude Code session comes a user message carrying project instructions in full, with nothing condensed and nothing cut off. That message is separate from the system prompt rather than part of it. Its text comes from the `CLAUDE.md` markdown files located in the working directory and the directories above it, which Claude Code reads at session start. Files with that name in subdirectories are handled differently and load on demand.